**I don't have a pitch or a broken experiment, just a big-picture question about my research direction. How does the scientific-problem-selection skill handle that?**

That case falls under its third option, "Ask a Strategic Question". The skill, found in the bio-research plugin of Anthropic's anthropics/knowledge-work-plugins repository, has Claude request the question in 1-2 sentences and reply with a summary no longer than a paragraph. The summary notes the broader context and rephrases the question to highlight its crux, confirming alignment with your thinking. Two follow-ups come next, and brief answers are fine. One concerns the setting, meaning whether the question is about a current or a future project. The other asks for a bit more detail about what you're thinking.